**"Do not deliver the page twice" (Claude for Manufacturing)**

"Do not deliver the page twice" is a rule in the Claude for Manufacturing artifact style. A skill publishes its artifact and never also hands over the same content as a downloadable `.html` file. One kind of file may ship beside the artifact: a genuinely different deliverable that the skill already promises. The style guide, `shared/artifact-style.md`, gives two examples of that, the XLSX dataset and the pulse's short Operations page.